**Delivering queued messages without waiting for the turn to finish**

To cut the current turn short and push every queued message through together, a Claude Code user can press ctrl+enter, or the sequence ctrl+x ctrl+s. Gray text marks any sent or queued message that has not yet been received by the model. The changelog calls this shortcut the send-now key and lists it among the additions in Claude Code 2.1.275.